Eleven Claude plugins, built and inspired by Anthropic's own work, were released as open source. By name, the set runs from bio-research, customer-support, data, enterprise-search, finance and legal to marketing, product-management, productivity and sales, plus cowork-plugin-management for creating or customizing plugins. All 11 live in the GitHub repository anthropics/knowledge-work-plugins.